**Why a custom connector shows another service's name**

A Team or Enterprise member may find that a connector their owner added to Claude appears with a known service's name and branding, with no "Custom" label. Nothing has been swapped: Claude still reaches the precise URL the owner typed and works with the tools of that remote Model Context Protocol (MCP) server. Removing or re-adding it is unnecessary. The cause is a domain match, as with a Workato workspace URL, between the custom connector's URL and a listing in the Connectors Directory.